**Q: My interactive connector in Claude either doesn't show up or shows up and ignores my clicks. What should I try?**

The fix depends on which symptom you have.

When the interface isn't appearing, check that the connector is connected and enabled for your current conversation. Then try starting a new conversation and asking Claude a question that the connector handles.

When the interface appears but doesn't respond to interactions, check your internet connection first. Next, refresh the page, or restart the app if you are using Claude Desktop. Should the problem persist after that, disconnect the connector and reconnect it from your connectors.